MCP tunnels, available on Claude Platform as a research preview, let Claude call an MCP server that a developer keeps private. Once the tunnel and the server are running, Claude can reach the server even though nothing listens on a public port. To try the feature, request access through the form at https://claude.com/form/mcp-tunnels. Claude Enterprise has its own documentation for MCP tunnels, titled MCP tunnels in Claude Enterprise, which is kept apart from the Claude Platform material.